Several stored logins that Priyanka's research agents relied on disappeared together after a weekend cleanup by her platform team. She wonders whether one action could explain them all.

One action can. On Claude Platform, the credentials agents use to access external tools live in vaults, which are containers scoped to a workspace. Permanently deleting a vault on the API platform deletes the credentials stored in it too. The Claude Compliance API activity feed records that event as `platform_vault_deleted`:

```
GET /v1/compliance/activities?activity_types[]=platform_vault_deleted
```

In each result, `vault_id` holds the deleted vault, for example "vlt_01HX...". If Priyanka finds the vault that held her agents' credentials there, the missing logins went with it. She keeps paging until `has_more` is `false`, since a page can hold fewer than `limit` activities while more remain.